**Can I pick where Claude runs without clicking the environment selector? Claude Desktop, Code tab.**

Yes, as long as you're on the new session screen and using the current Code tab layout. An environment is the place where Claude runs for that session. On macOS, hold Cmd+Option and press a digit from 1 to 9 to select an environment. Cmd+Option+0 does something different: it opens the **New environment** dialog. On Windows and Linux, Cmd+Option becomes Alt, so the equivalents are Alt+1 through Alt+9 for selecting and Alt+0 for the dialog. Both shortcuts belong to the new session screen in the current layout, so check those two conditions before you rely on them.